**Rules for `passthrough` user profile IDs across thread turns**

*Per-request or per-thread? Terse answer please. Claude message threads.*

Per thread. On message threads (Claude API, beta), send the same `passthrough` user profile ID on every request, or send it on none. A continue request, which carries only new messages and the previous response `id`, is compared with the create request that started the thread. Adding, changing or leaving out the ID returns a 404 error with `error.details.error_code` set to `thread_not_found`.

The usual recovery for that code is a replay, where you send the full conversation in a new create request. When the ID differed by mistake, correct it and retry the continue request instead, because a replay can lose earlier thinking blocks.